Reviewing notes from an eye clinic, an auditor keeps finding "diabetic retinopathy" with no word about how advanced it is. Before she queries the physicians, she needs to know whether the diagnosis codes themselves separate milder cases from more serious ones.

Claude can look this up through its ICD-10 connector, which provides the 2026 ICD-10-CM diagnosis codes and serves auditors and Clinical Documentation Improvement (CDI) specialists who review how specific documentation is. With ICD-10 Codes connected from the connectors directory, she types:

"Search for diabetes codes with retinopathy complications - which codes distinguish between severity levels?"

The connector's `search_codes` tool finds diagnoses by disease name or medical terminology. By default, a description search returns only HIPAA-valid codes and leaves out category headers, the grouping codes that cannot be billed. The results show her which codes separate the severity levels of the complication.